**Half the traffic on each platform, different data handling**

During a gradual migration, a puzzle publisher's crossword-clue generator sends some requests to Claude on Amazon Bedrock and the rest to Claude Platform on AWS. Both go through AWS, so the developer assumes they are handled alike. They aren't.

| | Amazon Bedrock | Claude Platform on AWS |
| --- | --- | --- |
| Data processor | AWS | Anthropic, as an independent data processor for inference data |
| Anthropic's Zero Data Retention (ZDR) program | Does not apply | Available on request through the Anthropic account representative |

On Bedrock, Anthropic does not retain inference inputs or outputs. On Claude Platform on AWS, ZDR follows the first-party Claude API policy.

One rule spans both routes: the data retention requirement for Covered Models, a group that includes Claude Opus 5.6, applies on both platforms. Routing a Covered Model request through Bedrock doesn't remove that requirement.